**Q: I assumed that in a tool-calling loop each turn always costs more tokens than the last, since the history only gets longer. Isn't that unavoidable?**

Not once compaction is on. With SDK-based automatic context compaction (the `compaction_control` parameter in the Anthropic Python SDK, 0.74.1 or later), the history is swapped for a summary whenever token usage exceeds a configurable threshold. Per-turn usage therefore does not grow linearly: it climbs, drops after each compaction event, and climbs again.

The reduction shows up on the turn that follows the compaction. In the Claude Cookbook support-ticket run of November 24, 2025, input rose from 1,774 tokens on turn 17 to 4,914 on turn 24, then fell to 2,077 on turn 25. For Opus 4.6, the recommendation is server-side compaction rather than this SDK-based approach.